**Q: Claude Code effort cap: one global value only, or per model too?**

Both placements are available. The Claude Code setting that caps the effort level is called `maxEffortLevel`, and it can go in either of two places. The first is the top level of your settings. The second is under `modelSettings`, where you set `maxEffortLevel` per model.

The per-model placement is the one to use when you want the effort cap tied to a specific model. According to Anthropic's Claude Code changelog, the setting exists so that admins can keep spend predictable, and it applies on every provider, including Amazon Bedrock, Google Cloud, and Microsoft Foundry.